At an animation studio, the pipeline engineers work through the Claude Platform, while artists and producers have Claude Enterprise. A tools developer who wants usage reports for both groups finds two analytics entries in the Admin API reference and plans a single client with a single credential.

That plan doesn't work, because the Claude Code Analytics API and the Claude Enterprise Analytics API are separate APIs even though the Admin API reference lists both. The product an organization manages decides which one applies. Organizations that use the Claude Platform get daily Claude Code productivity metrics from the Claude Code Analytics API, with a Console Admin API key. Claude Enterprise organizations get engagement, adoption, and cost data from the Claude Enterprise Analytics API, with an Analytics API key from claude.ai.

Since the studio has both products, it can provision both keys and query each API for its own data.